Real-outcome evaluation means running a Claude app through its actual entry point, the function, endpoint or script that produces the output that matters, and grading what really results. It is the preferred method whenever it is possible. Stubbing the app's tools ranks below it as a fallback, reserved for flows that cannot be run safely or cannot be run reproducibly.